**Most streams on the default threads, one stream elsewhere**

Consider a Java service where a single export feature should stream from Claude on threads of its own, while everything else keeps the standard setup. In the Anthropic Java SDK, the standard setup leaves the calling thread unblocked by running async streams on a cached thread pool that belongs to the client. Only the export call needs to change. It names its own pool at subscription time, through the `Executor` argument of `subscribe()`.

```java
import java.util.concurrent.Executor;
import java.util.concurrent.Executors;

Executor executor = Executors.newFixedThreadPool(4);
client.async().messages().createStreaming(params) // params: MessageCreateParams
    .subscribe(chunk -> IO.println(chunk), executor);
```